Consider a coordinator agent that permits `a.example` and `b.example`, and a subagent on its roster that permits `b.example` and `c.example`. The subagent's `web_search` and `web_fetch` calls can reach only `b.example`, and a domain blocked by either agent stays blocked. The subagent is bound by its own lists, by those of each agent that called it, and by whatever lists the coordinator currently holds. This is how Claude Managed Agents multiagent sessions (beta) layer `allowed_domains` (by intersection) and `blocked_domains` (by union).